Credential deletion is the final step of removing a Claude Enterprise MCP tunnel install, and it keeps a new install from using the same certificate authority (CA) again. Touch the departing install only. If you moved the CA to another host, confirm it is on the new first host before deleting `data/`. On Docker Compose, use the full path, which protects other directories with that name:

```bash
sudo rm -r /path/to/mcp-tunnel/data
```

Delete any backup of these credentials when no install uses the CA.